`sshHostAllowlist` is the Claude Desktop managed setting that lists allowed SSH hosts. Release v19.28495.1 (2026-12-15) gave removals from the list a further effect: removing a host also closed open connections to it and ended the work running there. The same release took the setting out of beta and left its defaults unchanged.